The service partners page of the Claude Marketplace, at claude.com/marketplace/service-partners, lists certified experts that an organization can bring in to roll Claude out across the whole organization. Its "All partners" directory shows 420 partners. Each entry carries a tier label such as Global Premier, Preferred or Select, next to a short description of the firm.